Six kinds of client work can be handled by asking Claude: keeping client records, moving deals through a pipeline, drafting proposals and contracts, managing projects, logging time, and creating invoices. These match the key features of the Bonsai plugin in the Claude marketplace, where they are labelled CRM, Deals, Proposals and contracts, Projects, Time tracking, and Invoices. Proposals and contracts count as a single area among the six.